Null checks around a request's base URL have nothing left to catch once a project is on the Claude API Java SDK for API version `2026-10-21`. Reading the value still gives a plain `String`, and it always has a value. Setting it is stricter: you can't pass `null`, and you can't pass an `Optional<String>`, since that overload is gone. Hand an actual string to `baseUrl(String)` on the builder and read it back with `HttpRequest.baseUrl()`.

```java
HttpRequest.builder()
    .method(HttpMethod.GET)
    .baseUrl("https://api.anthropic.com")
    .build();
```